Henrik administers Azure for an engineering firm and set up company sign-in through the operating system's identity broker. He notices that terminal sessions still depend on each engineer's own Azure credentials.

Claude Code in the terminal can't use the OS identity broker. With in-app Workforce Identity or Entra ID sign-in on the `broker` flow, Claude Code uses the Enterprise Admin Console connection, but the developer's own Google Cloud or Azure credentials sign model requests until the administrator allows browser sign-in. The `/status` rows confirm this case.

Henrik can turn on **Allow Claude Code to sign in with the browser instead of the Entra broker**. Claude Code 2.1.345 and later then signs developers in with the browser. He should warn engineers first, because Claude Code refuses each prompt until they sign in with `/login`.